**Questions and answers about Isometric's Claude plugin**

*What kind of company or platform does Isometric say it is?*
In its Claude marketplace listing, Isometric calls itself "the agentic certification platform for the industrial economy."

*Do its AI agents replace human verifiers?*
Isometric does not describe it that way. Its account is that the agents work alongside human verifiers. The agents review every data point, and Isometric says this leaves expert judgment free for the calls that matter.

*Which sectors does the platform cover?*
Isometric names a range running from carbon removal and superpollutant reduction to low-carbon energy, fuels, and materials, and says all of these sit together on one platform.

*Which of the plugin's tools have to do with protocols?*
Four of them carry the `protocols_` prefix: `protocols_list`, `protocols_get_metadata`, `protocols_get_content`, and `protocols_analyze`.

*What else does the plugin include?*
Nine more tools bring the total to 13. They are `how_to`, `isometric_docs_get`, `isometric_docs_list`, `me`, `openapi_documents_get_object`, `openapi_documents_list_objects`, `skills_get`, `skills_list`, and `submit_feedback`.

*Whose description is this?*
The statements about agents, verifiers and sector coverage come from Isometric's own marketplace listing and reflect how Isometric presents its platform.